Nobody is present to answer prompts in an unattended GitHub Action job, and the Claude Security plugin for Claude Code settles them ahead of time. The scan's start confirmation is treated as already answered "Yes" by the act of invoking the skill. Any question that a scan recipe would put to a user is resolved with that recipe's "I don't know" default, and the choice made is stated. These rules belong to the plugin's ci-review skill, whose instruction is "Ask no questions at any point."